**Is an outcome verdict in Claude Managed Agents just pass or fail?**

My handler treats every evaluation-end event as a boolean and then assumes the session is done. It breaks sometimes.

**Answer:** A boolean is too narrow. In Claude Managed Agents (beta), the `span.outcome_evaluation_end` event closes an evaluation cycle for an outcome, the rubric-graded result the agent is pursuing. Its `result` field takes one of five values: `satisfied`, `needs_revision`, `max_iterations_reached`, `failed` or `interrupted`.

Some of these don't mean the work has ended. With `satisfied`, the session moves to `idle`. With `needs_revision`, the agent begins another iteration cycle, so a handler that stops listening at that point misses the remaining work.